**The layout of an S&P Global earnings preview**

The earnings-preview-single skill belongs to the S&P Global partner plugin in the GitHub repository anthropics/financial-services. It has Claude produce an equity research preview of one company's upcoming earnings report as an HTML file of 4-5 pages. The report has two halves that are meant to stay tightly integrated: narrative on pages 1-2 and figures on pages 3-5. A mandatory appendix of data sources and calculations follows.

The first page carries the cover and thesis. An AI disclaimer banner sits at the top, followed by a header giving the company name with its ticker, the industry and the report date. The title is thematic and specific to the quarter being previewed.

Page 2 closes the narrative with two short lists, among other material. "Themes to Watch" has 3-5 forward-looking bullets, each at most 1-2 sentences, on what management needs to deliver, what could surprise and what bearish investors focus on. "Recent News & Developments" has 3-5 one-line items from the last 60 days, each with a date, headline and brief impact assessment. Only news that could affect the upcoming results or guidance qualifies.

Of the eight figures, the last four turn to the stock and its peers: a 1-year price line marked at earnings dates, performance against competitors indexed to 100, a horizontal bar chart of LTM P/E (price over the last four quarters' earnings per share), and a competitor comparison table.

The appendix documents every claim in the report, numeric or not, under the columns Ref #, Fact, Value and Source & Derivation. Each number in the body must be a clickable link to its appendix row; one unlinked number makes the report incomplete.